Marisol, a marine ecologist, came back from a long field season in February 2027 and opened the science app on her laptop that she had used for analysis the previous autumn. It no longer let her in, and she started hunting for a newer installer.

There is no new installer to find. The standalone Claude Science desktop app has closed, and Claude Science has moved into Claude itself, where it is something you turn on instead of a program you install. Access to the standalone app ended on December 16, 2026, and for Enterprise it ended on January 8, 2027, so both dates had passed by the time Marisol returned. Her path forward is to turn on Claude Science in Claude, and, since she used the app before, to visit claude.ai/move-claude-science to add her earlier work to Claude.